**Doing nothing is how an application makes Claude wait**

A developer might look for an endpoint or open stream that keeps Claude paused while a long export runs. Async tools on the Claude Messages API have none. Claude's response has finished by the time the pause begins, and the application just postpones its next request. It resumes when a running tool call has something to report, when the user writes, or when the time limit runs out, whichever happens earliest. Postponing the answer in this way is called holding the `wait` call.